Priya runs the platform team at a logistics company. A nightly job that summarizes shipment exceptions runs under its own non-human identity, and she wants that identity to work inside the team's "routing" workspace on Claude Platform instead of asking a colleague to lend personal access.

The Claude API has an endpoint for this, Create Service Account Workspace Member. It adds a service account to a workspace with a chosen `workspace_role`:

```
POST /v1/organizations/workspaces/{workspace_id}/service_accounts
```

The `workspace_id` path parameter is the ID of the workspace that should receive the new member, so Priya puts the routing workspace's ID there. The request body names the service account and its role. She has to authenticate with an OAuth access token carrying the `org:admin` scope, because this endpoint does not accept Admin API keys.